Calls from a Node/TypeScript MCP server to an upstream API should carry a timeout, and data coming back should be validated at the point where it goes into `structuredContent`. The codebase as a whole should be strict TypeScript containing no `any`. These implementation items come from the quality checklist in the mcp-builder skill's guide for SDK v2, which also requires each upstream request to forward the handler's signal, reached in v2 as `ctx.mcpReq.signal`.